**Q: Which fields can connector usage be sorted by? I tried `order_by=write_call_count` on data from April 2026 and got a 400.**

The dates caused that error. On the Claude API's beta Get Connector Usage endpoint (Claude Enterprise plan, `read:analytics` key), `order_by` supports `connector_name` (the default), `distinct_user_count`, `read_call_count`, `unclassified_call_count` and `write_call_count`, and an unsupported value returns 400. The three call-count fields, `read_call_count`, `write_call_count` and `unclassified_call_count`, also return 400 when the requested dates include any day before 2026-05-29. April 2026 falls before that cutoff, while this request does not:

```
GET /v1/organizations/analytics/connectors?date=2026-06-02&order_by=write_call_count
```

The 2026-05-29 cutoff does not cover `distinct_user_count` or `connector_name`.